To run inside a container, the Python Claude Agent SDK research agent from the Claude Cookbook needs its dependencies, its own code in `research_agent/`, the helpers in `utils/`, and three hosting files: `server.py`, `run_once.py` and `entrypoint.sh`. All of these land under `/app`, dependencies first via `pip install --no-cache-dir -r hosting/requirements.txt`, and `entrypoint.sh` is made executable. The file that does this in the "Hosting your agent" recipe is `hosting/Dockerfile`. Because it copies directories from outside `hosting/`, the build context is the parent directory `claude_agent_sdk/`:

```bash
docker build -f hosting/Dockerfile -t research-agent .
```